After each build, a game studio's agent on Claude Platform checks thousands of localized dialogue strings while the team is asleep. The developer limits the size of each response, yet the run as a whole still sprawls, and the model has no sense of how much it has used.

A task budget fits this unattended loop. It is a single token allowance shared by every request in the loop, and the model sees it counting down, so it can pace its work. `max_tokens`, by contrast, stops one response and is invisible to the model.

Because the budget counts tokens, it limits seconds only indirectly, and it is a signal that nothing enforces. A morning deadline therefore also needs a task timeout in the studio's code. The budget should sit above what healthy runs need and stay unchanged mid-task, since a change invalidates the cache.